**Paying for an hour of cache that a session never needs**

About a fifth of session cost went to unneeded cache lifetime in Anthropic's triage runs on Claude Sonnet 5.5 whose gaps stayed under five minutes. The job covered 20 issues, three runs per configuration. Waits of 2 minutes left the cheaper option ahead by 21% to 24% in each run, and having no waits left it ahead by 19% on average, near the roughly 20% implied by the higher price of 1-hour writes. That cheaper option is the Claude API's 5-minute prompt cache setting.